**Drill-down recipe: from the whole organization to one Claude API key**

An investigation of Claude API traffic in a Claude Console organization often runs in three moves, all through the Python SDK and the beta Usage and Cost Analytics API. Rows expose dimensions in `row.group` and metrics in `row.usage` or `row.cost`.

**Move 1: find who is calling.** Grouping by `actor` (the identity a request is attributed to) and ordering by `requests` ranks users, service accounts, and API keys by request count.

```python
import anthropic

client = anthropic.Anthropic()
week = dict(starting_at="2026-09-01T00:00:00Z", ending_at="2026-09-08T00:00:00Z")

for row in client.beta.organization.analytics.usage.list(
    **week, group_by=["actor"], order_by="requests", limit=25
):
    print(row.group.actor, row.usage.requests)
```

Here `limit=25` is the page size, and the SDK keeps fetching pages while the loop reads.

**Move 2: isolate a key in a workspace.** Look up the IDs in the Claude Console or through the List API Keys and List Workspaces endpoints, then pass them as filters. Grouping by `service_tier` yields one row for each tier over the full week.

```python
scope = dict(
    workspace_ids=["wrkspc_01JwQvzr7rXLA5AGx3HKfFUJ"],
    api_key_ids=["apikey_01Rj2N8SVvo6BePZj99NhmiT"],
    group_by=["service_tier"],
)

for row in client.beta.organization.analytics.usage.list(**week, **scope):
    print(row.group.service_tier, row.usage.total_tokens)
```

**Move 3: price it.** The usage method calls `GET /v1/organizations/analytics/usage`, which counts tokens. Its sibling, `GET /v1/organizations/analytics/cost`, takes identical filters, dimensions, and time buckets, so the arguments are reusable.

```python
for row in client.beta.organization.analytics.cost.list(**week, **scope):
    print(row.group.service_tier, row.cost.amount)
```

The printed `amount` is in cents. Requests served under a Priority Tier commitment add no token cost to it.